**Q: I still have older custom commands in `.claude/commands/`. I thought the frontmatter options were only for skills. Do I have to convert them?**

Not for most options. In Claude Code, custom commands have been merged into skills, and existing command files keep working. A command file in `.claude/commands/` accepts the same YAML frontmatter fields as a skill's `SKILL.md`, with two exceptions: `name` and `paths`.

You can therefore add `description`, `allowed-tools` or `disable-model-invocation: true` directly to a command file. That last field matters because Claude can invoke these commands without you typing them. Convert a command when it needs supporting files such as scripts. For example, move `.claude/commands/deploy.md` to `.claude/skills/deploy/SKILL.md`, and you still type `/deploy`.